Two friends run a comedy video series on weekends and are falling behind on everything that follows recording. One remembers a great joke from some earlier episode but not which one, the sound needs tidying, nothing has captions, and the social accounts have gone quiet.

According to the Riverside listing in the Claude marketplace, Claude connected to Riverside, a platform for creating videos and podcasts, can take on these chores. The listing says Claude can find any moment across a user's episodes, cut clips, make edits, clean up the audio, add captions and branding, draft show notes and social posts, and publish to the user's channels. Once the connector is added, the pair could ask Claude to locate the joke, cut it as a clip, caption it, draft a post, and publish it to their channels.